A catch-up loop fetches the Compliance API Activity Feed activities recorded since the last poll. It begins at the stored cursor, saves each page's `data`, advances the cursor to `first_id` only if that field is not null, and exits once `has_more` is false. Persisting the cursor is the final step. A stored Activity Feed cursor survives key rotation.

```text
cursor = stored_cursor
loop:
  page = GET /v1/compliance/activities?before_id={cursor}&limit=5000
  store(page.data)
  if page.first_id is not null:
    cursor = page.first_id
  if not page.has_more: break
persist(cursor)
```